The **tres-data-collection-commit** skill in the TRES Finance plugin for Claude Code starts a Commit, the run that collects on-chain data into Tres Finance, and it lists the wording that should trigger it. Any request mentioning "commit", "collect", "data collection", "pull data", "fetch on-chain data", "sync wallets" or "refresh balances" is meant to activate it. It is also meant to trigger when a user has just finished uploading wallets and is ready to bring in on-chain data. Example phrases include "Run the commit", "Pull balances for everything" and "Sync my wallets".